**Is there anything I can't pass through to a linked customer's bill?**

*Pricing our product on the assumption that 100% of Claude API usage lands on the customer's organization.*

Budget for these two exceptions in the linked billing beta, both of which must be billed to you:

- **Billable code execution features.** A request that uses them and bills a customer returns `400 invalid_request_error`. Send it as your operator service account (the service account that operates your OAuth app), billed to you.
- **Requests in a Message Batch.** One that bills a customer produces an `errored` batch result with `invalid_request_error`.

Neither error has an error code. If Anthropic has limited your organization to billing customers, you can't pay for requests yourself, so that fix is unavailable, and you can't use Message Batches either.